**Four tools with the `ZohoMCP_` prefix**

Four tools named `ZohoMCP_executeTool`, `ZohoMCP_getFeatures`, `ZohoMCP_getSchema` and `ZohoMCP_listTools` appear together on a single Claude marketplace listing on claude.com. None of the four names mentions a sprint, a project or a work item, although those are among the things that the listing says the connector works with. The connector that supplies this set of tools is the Zoho Sprints MCP connector, which lets AI assistants manage agile projects using natural language.